**Header's right, list validates, no 400. What else in my request could block the fallback?**

Look at two features of the request itself, since either can keep server-side fallback (beta, `server-side-fallback-2026-07-01`) from retrying a refusal on another model.

The first is a message thread. When the request is on a thread, the API might skip a fallback model. To fall back to a model that was skipped, send the full conversation without a thread.

The second is a schema. Among requests that use structured outputs or strict tool use, some cases get no fallback. This applies to particular cases only, so treat a schema as a suspect and check the response's `stop_details` and `usage.iterations` for the more likely causes first.